**How do I pay for Claude Tag during setup, and when do the spending caps go on?**

Funding Claude Tag (Claude working in your Slack channels) on day one follows a short sequence. First, buy usage credits during setup. Some organizations don't see that step, and they set the monthly limit at launch instead. Next, launch. After launch, open the Usage page and put a limit on your pilot channel, the single channel where the rollout starts.

Finish by checking the organization spend limit. If you didn't set it at launch, add it now. Note that these limits are on the Usage page and not the Claude Tag settings page, which is easy to miss.